# `report:read:user`, `report:read:list_users` and `report:read:user_activities`

`report:read:user` is the granular OAuth scope for the Zoom endpoint "Get meeting reports" in the `granular-scopes.md` file of the partner-built Zoom plugin for Claude (anthropics/knowledge-work-plugins). It should not be confused with `report:read:meeting`, which belongs to "Get meeting detail reports". Two similarly named scopes serve other endpoints: `report:read:list_users` covers "Get active or inactive host reports", and `report:read:user_activities` covers "Get sign In / sign out activity report". All three are listed with `:admin` or `:master`.

```
report:read:user:admin
report:read:list_users:admin
report:read:user_activities:admin
```